**Contents of the inputs review page**

The inputs review page is a custom page in the `claude-api` skill's eval workflow on which a user looks over the inputs of an eval. It omits none of them: every input appears in full, accompanied by its id and its tags. Two pieces of guidance are printed on it as well, namely the question the user is being asked and the way to reply. Replies are given in chat and refer to inputs by case id.